One retry helper serves an entire live sports-commentary backend. It catches `httpx` exception types for the score feed and for the Claude calls that write match summaries. A tracing agent also hooks into `httpx`. The team is upgrading to the `anthropic` Python SDK 1.x and must decide how to handle HTTP imports.

SDK 1.x replaced `httpx` with its fork `httpx2`, and an application has two routes. One is editing imports file by file so that objects bound for the SDK come from `httpx2`. The other is calling `httpx2.alias_httpx()`, which points `import httpx` at `httpx2` for the whole process.

The alias fits this backend. It is the better choice when an application shares clients, transports or exception types between the SDK and other `httpx` code, or depends on tooling that patches `httpx`, such as tracing/APM instrumentation or HTTP mocking. It must run before anything imports `httpx` or `httpcore`.